Every species entry in a birdwatching app has a paragraph of field marks and a reference photo. The developer plans to pack both into the record that Claude quotes from when a user asks about a warbler.

For the paragraph, the fit is a `search_result` block in the Messages API, which passes your content with a source and title so answers can cite it. Its `content` array supports text only, with no images or other media:

```json
{
  "type": "search_result",
  "source": "https://example.com/birds/yellow-warbler",
  "title": "Yellow Warbler",
  "content": [{ "type": "text", "text": "Bright yellow overall, with a plain face." }],
  "citations": { "enabled": true }
}
```

The photo can still reach Claude as a separate image block placed next to the search result in the user message, where any content types may sit together. That arrangement doesn't carry over to tool results: a `tool_result` that includes a `search_result` must contain nothing but `search_result` blocks.